**Forum thread: keep-alive rejected on Claude Opus 5.5 with structured outputs**

**Question.** My invoice-entry tool runs on Claude Opus 5.5 with structured outputs. A clerk spends about ten minutes before every turn, rarely more than an hour. To stop the 5-minute prompt cache from expiring, I replay the last request with cURL, and the Messages API refuses it:

```bash
jq '.max_tokens = 0 | del(.stream)' last_request.json | \
  curl https://api.anthropic.com/v1/messages \
    -H "x-api-key: $ANTHROPIC_API_KEY" \
    -H "anthropic-version: 2026-10-21" \
    -H "content-type: application/json" \
    --data-binary @-
```

**Accepted answer.** The command has the right shape for a pre-warming request: the prior body with `max_tokens` at 0 and `stream` dropped, because such a request cannot stream. When accepted, it renews the cache lifetime, generates nothing, and costs slightly more than a cache read. The prefix has to stay identical down to the byte.

Your body is the problem. A `max_tokens: 0` request is rejected when it uses structured outputs, a forced tool choice, or `thinking.type: "enabled"`. Workloads with those settings should buy the 1-hour cache duration. Default adaptive thinking on Claude Fable 5.1 and Claude Fable 5.2 is accepted. The top-level `compaction` parameter is another trigger, so never reuse a compaction-on-demand request this way.

Your traffic points to the 1-hour duration anyway. On Opus 5.5 and Claude Sonnet 5.5, when each turn follows a wait over 5 minutes and few waits top an hour, keep-alive was the dearer choice in Anthropic's tests: a few percent more with 6-minute pauses and more than 50% more with 45-minute pauses.

**Comment.** For anyone whose body is eligible: copy every header from the original call. If it had an `anthropic-beta` header, add it to the command, or the beta-gated fields get rejected.